Full-disk recovery for self-hosted Claude Managed Agents on Docker Compose is a six-step procedure, done in this order:

1. Pick the volume of a session that you no longer need.
2. Stop the containers.
3. Copy the volume's files, if you want them.
4. Delete the volume, which is permanent.
5. Restart the database.
6. Prevent the disk from filling again.

Act quickly. With no space left on Docker's disk, PostgreSQL can stop within minutes, and from that point read requests fail along with writes.